**Some generated files fetch fine, others fail**

*Question:* I send every file ID I find in a chat to `/v1/compliance/apps/chats/files/*`. Most succeed, but some generated ones return 400. Is that random?

*Answer:* It depends on the ID form. The Claude Compliance API's file endpoints accept the IDs in a chat message's `files` array and the IDs of project files, including `claude_proj_file_...` IDs. The `generated_files` array holds two forms, and the file endpoints accept only one of them: `claude_file_...` works, while `claude_gen_file_...` returns a 400 `invalid_request_error`:

```text
Invalid claude_file_id format: 'claude_gen_file_01TbR8wAcCeFhJkLnPqStUvX'
```

To get content or metadata for anything in `generated_files`, use `/v1/compliance/apps/chats/generated-files/*`, which accepts both forms.